On August 27, 2026, the manager of a small architecture studio on a Team plan heard that Claude could now open websites by itself. One designer used a Mac, another Windows, and a third Linux. None had seen the feature yet, and she wanted to know who would get it.

The feature was the built-in browser in Claude Cowork. Anthropic's announcement of August 26, 2026 said it was rolling out over the coming week to Pro, Max, Ultra, and Team plans in the Claude desktop app, on macOS, Windows, and Linux (in beta).

Her studio's plan and all three operating systems were on that list, with the beta label attached to Linux. Because the rollout was spread over a week, not seeing the browser a day after the announcement was consistent with the schedule Anthropic gave.